**How do I send the `ant` CLI's Amazon Bedrock traffic to a URL of my own?**

Set `--bedrock-base-url`, or its environment variable `ANTHROPIC_BEDROCK_BASE_URL`. Normally `ant`, the Claude Platform CLI, uses two Bedrock URLs: `https://bedrock.{region}.amazonaws.com/anthropic` for the `beta:bedrock:*` commands and `https://bedrock-runtime.{region}.amazonaws.com` for other commands such as `ant messages create`. Your value replaces both.

The CLI uses the URL exactly as you write it and appends no `/anthropic` path, so include that path yourself if the `beta:bedrock:*` commands need it at your destination:

```sh
export ANTHROPIC_BEDROCK_REGION=us-east-1
export ANTHROPIC_BEDROCK_BASE_URL=https://example.com/anthropic
ant beta:bedrock:agents list
```

The general `--base-url` and `ANTHROPIC_BASE_URL` settings won't do this job, since they are not used with Bedrock credentials.